A fantasy football advisor running on `claude-opus-4-8` offers a "why this lineup?" drawer that is fed from the streamed reasoning. The events arrive and the final advice is fine, yet the drawer is empty.

The thinking display setting determines what text the `thinking_delta` events in a Messages API stream carry. It has four values:

- `"omitted"`: no text.
- `"summarized"`: a summary of Claude's reasoning.
- `"updates"` (beta): only the progress updates that some models write between tool calls.
- `"titles"` (beta): short titles that say what Claude is working on.

On Claude 4.7 and later models, which include `claude-opus-4-8`, and on Claude Mythos Preview, the default is `"omitted"`. The deltas stay empty until the request chooses another value. For a drawer that explains the reasoning, `"summarized"` is the value that fits.